The first reduction in effort on a Claude app buys more than the second, and the second buys more than the third. Meanwhile, eval results scatter more widely at each lower level. A team hunting for lower cost at equal-or-better quality therefore gets diminishing returns and noisier evidence the further it descends. This shape is called stepwise saturation of effort savings, and the matching rule in a cost-reduction search is to halt effort cuts inside the eval's noise band.